After reading the table of ways to link his document system, a shift supervisor says, "Fine, just hook it up." Then the line calls, and he adds "later."

The `onboarding` skill in the Claude for Manufacturing plugin would not have made the link on either request. Its rule is "Onboarding reports options; it never connects." For systems outside the four supported connectors, Claude is to give no setup steps, attempt no connection and take no credential. Connector auth is always owner-initiated. The plant chooses a route, and a separate skill, `custom-connector`, does the work.

His "later" is a complete answer, because Step 12, the connector options step, is deferrable. The word ends the step, and each system stays on the gaps list, the report of what is still missing, marked *connector options not reviewed*.